**Q: My eval for our Claude app runs and gives a score. Even if it's a bit buggy, surely optimizing against it beats doing nothing?**

It can be worse than doing nothing. A runnable eval is not yet a trustworthy one. If the measurement is broken, hill-climbing (repeatedly changing the app and rerunning the eval) "improves" an artifact of the harness, meaning the machinery that runs and scores your cases. You declare victory and ship nothing.

The `/claude-api hillclimb` flow therefore requires proving the harness sound before round 1. Those checks include confirming the eval can detect the improvement you want, probing that the mechanism the score depends on is actually wired up, recomputing the headline number from raw per-case results, and spot-checking the grading on baseline failures.